**Doesn't filtering on `{ component: 'Pane' }` already limit my Claude Code mod's hook to my own pane?**

No, that filter limits the `ui.render` hook to panes in general. It runs each time Claude Code draws a pane, so it needs a check to leave other mods' panes alone. For a pane, `e.requestId` holds the `id` that was passed to `$.ui.open`. Compare it with yours and return `next(e)` when they differ:

```javascript
const PANE = 'hello-tabs' // the id passed to $.ui.open

export function register(on) {
  on('ui.render', { component: 'Pane' }, async ($, e, next) => {
    if (e.requestId !== PANE) return next(e)
    const { Box, Text } = $.ui.resolve(e)
    return Box({ children: [Text({ children: ['Mine'] })] })
  })
}
```